**Q: Pretty sure anything under `/work` on an environment needs `ProcessEnvironmentWork`. My monitoring script on Claude Platform on AWS just reads `GET /v1/environments/{id}/work/stats`, so do I grant that?**

Don't grant it. `ProcessEnvironmentWork` is meant only for principals that run self-hosted environment workers. Your script needs the AWS IAM action `aws-external-anthropic:GetEnvironment`, which authorizes reading an environment and its work items:

```text
GET /v1/environments/{id}
GET /v1/environments/{id}/work
GET /v1/environments/{id}/work/{work_id}
GET /v1/environments/{id}/work/stats
```

If the script first lists environments through `GET /v1/environments`, add `aws-external-anthropic:ListEnvironments`, because that route has its own action. One nearby GET route is different: `GET /v1/environments/{id}/work/poll` does map to `ProcessEnvironmentWork`.